**Where can a Managed Agents session accept images? Just a list of platforms, please.**

Vision (image input) in Claude Managed Agents is listed as available on four platforms, for all Claude models on each:

- the Claude API
- Claude Platform on AWS
- Claude Models on Google Cloud (Anthropic managed)
- Amazon Bedrock

One of the four comes with a condition. On Amazon Bedrock, Managed Agents takes base64 sources only, so you embed the encoded image instead of referencing it by URL or by a Files API `file_id`. Keep in mind that Amazon Bedrock (bedrock-runtime) is a separate entry: its vision availability lists the Messages API only.